Someone with several workspaces in the Claude Console should decide which one will hold a tunnel before creating it, since a tunnel belongs to a single workspace. The workspace picker in the sidebar sets that choice. Creation itself takes a click on **New tunnel** and a name. All of this happens on the Console's MCP tunnels page (`platform.claude.com/workspaces/default/resources/mcp-tunnels`), part of the Claude Platform research preview for reaching private MCP servers.